An API key is not the only way for a Go application to authenticate to the Claude API. Basic usage of the Anthropic Go SDK passes a key with `option.WithAPIKey` or leaves the SDK to find one in `ANTHROPIC_API_KEY`. A developer weighing how a Go service should authenticate has further options to consider, and one of them is Workload Identity Federation.